`extraBodyParams`, an option of `RequestOptions::with()` in the Anthropic PHP SDK, adds keys to the body of a Claude API request. If a key matches a documented parameter, the extra value replaces that entire parameter, nested values included. In the example below, the `max_tokens` key replaces the `maxTokens` argument. The related option `extraQueryParams` has a different rule: set each query parameter in one place, either there or as a documented parameter.

```php
use Anthropic\RequestOptions;

$client = new Client();

$message = $client->messages->create(
    maxTokens: 1024,
    messages: [['role' => 'user', 'content' => 'Hello, Claude']],
    model: 'claude-opus-5-6',
    requestOptions: RequestOptions::with(extraBodyParams: ['max_tokens' => 2048]),
);
```